**`client.Beta.*` in the Go SDK**

`client.Beta.*` is the Go namespace for all Claude Managed Agents (beta) resources. It corresponds to `client.beta.*` in Python and TypeScript, two SDKs that share their method names. Go capitalizes its names and changes two common verbs: `create` becomes `New`, and `retrieve` becomes `Get`.

```
Python / TypeScript: client.beta.vaults.create    client.beta.vaults.retrieve
Go:                  client.Beta.Vaults.New       client.Beta.Vaults.Get
```